**`team { states }`: Linear workflow states**

The `states` field on a Linear `team` returns that team's workflow states, each with an `id`, `name`, `type`, `color` and `position`. Seven values are possible for `type`: `backlog`, `unstarted`, `started`, `completed`, `canceled`, `triage` and `duplicate`. The linear-api skill reference in Anthropic's claude-tag-plugins repository also lists three mutations for states in the Linear GraphQL API: one creates a state, one updates it and one archives it.

```graphql
team { states { nodes { id name type color position } } }

workflowStateCreate(input: {teamId, name, type, color, position})
workflowStateUpdate(id, input)
workflowStateArchive(id)
```